Turning a short brief into a single scheduled social media post is handled by one command in the JuzPost - Social Media Scheduler plugin, which is listed in the Claude marketplace. The post is drafted with JuzPost, and a confirmation comes before any scheduling of it takes place. The command for this is `/post`.